# Self-Test: Exact Go Values for Claude Managed Agents with MCP

Cover the answers and recall each value for the Go SDK. Claude Managed Agents is in beta, and MCP stands for Model Context Protocol.

**1. What URL and model does the "GitHub Assistant" example agent use?**
It declares the server `github` at `https://api.githubcopilot.com/mcp/`. The model is `anthropic.BetaManagedAgentsModelConfigParams{ID: "claude-opus-5-6"}`.

**2. An agent lists `{Name: "github", URL: "..."}` in `MCPServers`. What second piece completes the wiring?**
A `Tools` element has to repeat that name:

```go
{OfMCPToolset: &anthropic.BetaManagedAgentsMCPToolsetParams{MCPServerName: "github"}}
```

**3. How is the auto permission policy chosen for the agent toolset?**
It is the `OfAuto` variant of the union assigned to `PermissionPolicy` within `anthropic.BetaManagedAgentsAgentToolsetDefaultConfigParams`:

```go
PermissionPolicy: anthropic.BetaManagedAgentsAgentToolsetDefaultConfigParamsPermissionPolicyUnion{
    OfAuto: &anthropic.BetaManagedAgentsAutoPolicyParam{},
},
```

**4. Must the agent toolset be dropped to get rid of web search?**
No. The toolset stays in `Tools`, and its `Configs` slice gains the entry below. The GitHub example treats web fetch the same way.

```go
{OfWebSearch: &anthropic.BetaManagedAgentsWebSearchToolConfigParams{Enabled: anthropic.Bool(false)}}
```

**5. Which value fixes a session to one agent version?**
Use the typed variant of `anthropic.BetaSessionNewParamsAgentUnion`:

```go
OfBetaManagedAgentsAgent: &anthropic.BetaManagedAgentsAgentParams{
    ID:      agent.ID,
    Version: anthropic.Int(agent.Version),
},
```

**6. A project builds against Go SDK 2.16.0. Does answer 5 change?**
Yes. On 2.16.0 and all earlier versions the field name is plural: `OfBetaManagedAgentsAgents`.